Design systems move from standalone Claude Design (claude.ai/design) to Claude by the same process as projects. The owner of each design system can move it, or an owner of the organization can move everything at once. One exception applies: in an organization with the HIPAA-ready configuration, design systems move only when an Owner or Primary Owner uses "Move everything."